A chat notification at a furniture assembly help app says "Anthropic viewed content at" and then prints the moment the polling script noticed the record. That time is misleading. An Access Transparency event, delivered as an `anthropic_access` activity on the Compliance API Activity Feed, has two RFC 3339 timestamps of its own. `accessed_at` marks when the human access took place, and `created_at` marks when Anthropic recorded the event:

```json
{
  "created_at": "2026-06-08T17:12:09.812446Z",
  "accessed_at": "2026-06-08T17:12:06.478035Z"
}
```

The notification should print `accessed_at`, since the access might be earlier than the event's appearance in the feed. Visibility usually comes shortly after `created_at`, but it can lag, so the script shouldn't assume that a record is readable the instant it is recorded.